**How do I verify that role-based model restrictions took hold?**

*Claude Enterprise admin here. I limited models and effort for one custom role. What should a member of that role see, including in Claude Code?*

Start with the model picker: disabled models don't appear in it, and the effort menu stops at the cap set for the role. Next, ask the member to try switching to a disabled model in a conversation; it shouldn't be listed. In the Claude Code CLI, attempting the switch by command returns an error:

```
/model <disabled-model>
```

Replace `<disabled-model>` with a model that is disabled for that member. If the model is absent from the picker, effort stops at the cap and the command errors, the restriction is working.